A kitchen fitter quoted a job last month, and the customer has now said yes. He needs to ask for money up front, turn the quote into a bill, and add an extra cabinet that was agreed later.

BillingMart's MCP server, a plugin in the Claude marketplace, lists invoice and estimate tools whose names line up with these steps:

- `create_deposit_invoice` for the deposit
- `convert_estimate_to_invoice` for the accepted quote
- `add_line_item` and `add_to_invoice` for additions
- `create_draft_invoice` for a new draft invoice

He works with his BillingMart workspace by describing the job to Claude in natural language. According to BillingMart's listing, writes create drafts, and actions that send communications or move money become requests for human approval in BillingMart.